**Where the charges for Claude appear on Google Cloud**

At month end, the accountant at a real estate listings company asks a developer for Anthropic's invoice. The developer, who added Claude-written property descriptions, searches the mailbox and finds none. The feature calls Claude Models on Google Cloud (Anthropic managed), the Claude API run by Anthropic and reached through a Google Cloud project.

No such invoice exists. This offering bills through Google Cloud Marketplace, the charges appear on the Google Cloud bill, and Anthropic doesn't send a separate invoice.

Anthropic meters the usage and reports it to Google Cloud in Claude Consumption Units. One Claude Consumption Unit is $0.01 USD, so 10,000 units equal $100. The accountant should look at the Google Cloud bill. The developer can view usage and cost data on the **Usage** and **Cost** pages in the Claude Console.